A Legacy ZDR (legacy zero data retention) organization on Claude Platform can still use customer-managed encryption keys (CMEK). It switches a workspace to **Standard data retention**, which is 30 days, and uses the key in that workspace. The change applies only to the workspace that was switched. All of the organization's other workspaces keep Legacy ZDR.